**`ClaudeSDKClient` multi-turn pattern in the Python Claude Agent SDK**

`ClaudeSDKClient` and `ClaudeAgentOptions` are imported from `claude_agent_sdk`. Build the options with the allowed tools, open the client with `async with`, send a prompt with `await client.query()`, and read its messages from `client.receive_response()`. Repeating the query and loop on the same client continues the same session, the conversation history the agent has accumulated.

```python
import asyncio
from claude_agent_sdk import ClaudeSDKClient, ClaudeAgentOptions


async def main():
    options = ClaudeAgentOptions(
        allowed_tools=["Read", "Edit", "Glob", "Grep"],
    )

    async with ClaudeSDKClient(options=options) as client:
        await client.query("Analyze the auth module")
        async for message in client.receive_response():
            print(message)

        await client.query("Now refactor it to use JWT")
        async for message in client.receive_response():
            print(message)


asyncio.run(main())
```